A medical writer at a small device company is drafting a study protocol and wants to know how much room the part on how participants are measured and monitored should take. The clinical-trial-protocol skill in Anthropic's life-sciences GitHub repository sets targets for this. Its Step 4 subskill, in `references/04-protocol-operations.md`, generates Section 8, "Study Assessments and Procedures," with a target length of 800 lines. Within it, 8.1 Efficacy Assessments has a target of 100 lines, 8.2 Safety and Other Assessments has 200 lines, and 8.3 Adverse Events and Serious Adverse Events has 300 lines. Step 4 runs only after Step 3 is marked completed. The writer can add the skill in Claude Code with:

```bash
/plugin marketplace add anthropics/life-sciences
/plugin install clinical-trial-protocol@life-sciences
```